**Q: My slide decks have no Oak branding at all. Am I right that the accessibility part of the Oak National Academy plugin for Claude still applies to them?**

That's right. The component is `oak-accessibility`, and the plugin's Claude marketplace listing says it makes any artefact meet WCAG 2.2 AA, which is level AA of version 2.2 of the Web Content Accessibility Guidelines. The listing calls that standard "the accessibility floor for everything, Oak-branded or not". Besides bringing new work up to WCAG 2.2 AA, `oak-accessibility` audits existing artefacts against it. It is meant for use when creating or reviewing artefacts such as documents and slide decks, so your unbranded decks fall within its scope.